**Customers and staff: two audiences for trust in financial AI agents**

Agents at a financial institution interact with both customers and employees, and the two groups respond differently to AI-assisted processes. Anthropic's article "Building AI agents for financial services" (October 30, 2025) holds that building trust matters as much as technical deployment, and it gives advice for each group.

| | Customers | Staff |
|---|---|---|
| Main approach | Transparency | The organization's existing change management processes |
| What they should know | Whether they are dealing with an AI agent or a human, and what the agent can and cannot do | How agents work and when to trust their recommendations |
| Route onward | Straightforward pathways to human specialists when needed | A way to escalate concerns |

For employees, the article also recommends framing the conversation around enhancement rather than replacement. Its example is Block, whose internal AI agent had reached 4,000 active users among 10,000 employees, spread over 15 different job profiles in sales, design, product, customer success, and operations. Adoption doubled in one month, the article reported, and user engagement rose 40-50% weekly as employees discovered new uses.

The article's four requirements for managing real-time risk bear on both audiences. Reasoning must be transparent, so that financial professionals can validate it and explain it to clients. Complex or ambiguous financial situations need clear escalation pathways. Advisors need override capabilities that let them reject an AI recommendation when a client's circumstances warrant it. Fail-safe defaults should put customer protection ahead of operational efficiency.